**`/tmp/tear-sheet/` in the S&P Global tear-sheet skill**

`/tmp/tear-sheet/` is the intermediate file directory that the S&P Global tear-sheet skill (anthropics/financial-services) tells Claude to create first when pulling data. After each query step, Claude is to write the retrieved data immediately to the intermediate files named in the query plan of the audience's reference file, without deferring. The skill's reason is that "data written to disk is protected from context degradation in long conversations."

```bash
mkdir -p /tmp/tear-sheet/
```